**CreateSkill, ListSkills, GetSkill and DeleteSkill**

CreateSkill, ListSkills, GetSkill and DeleteSkill are the skill-level operations of the Claude Skills API, which is out of beta. In order, they create a skill, list skills, return one skill's details and delete a skill.

```
POST   /v1/skills               CreateSkill
GET    /v1/skills               ListSkills
GET    /v1/skills/{skill_id}    GetSkill
DELETE /v1/skills/{skill_id}    DeleteSkill
```

The last two address a specific skill through `skill_id`.